Hannah runs operations for a small analytics team that has just shut down an old deployment pipeline. The identity rule that pipeline used is still in her Anthropic organization, and she wants to retire it.

The Claude API has an archive operation for federation rules. It is a POST to the rule's path with `/archive` on the end:

```
POST /v1/organizations/federation_rules/{federation_rule_id}/archive
```

Hannah puts the old rule's ID in place of `{federation_rule_id}`. The credential matters here: archiving does not accept Admin API keys, so she has to authenticate with an OAuth access token that has the `org:admin` scope. Running `ant auth login --scope org:admin` gives her one, and a workload identity federation rule is the other way to get it.